**Briefing: from `AudioRawData` to a WAV file**

In the Zoom Video SDK for Windows, raw audio callbacks hand the application an `AudioRawData` object. The Raw Audio Capture example in the Zoom plugin, part of Anthropic's knowledge-work-plugins repository, reads that object through four methods:

- `GetBuffer()` returns the PCM sample buffer as a `char*`.
- `GetBufferLen()` returns the buffer's size in bytes.
- `GetSampleRate()` returns the sample rate, usually 32000.
- `GetChannelNum()` returns the channel count, 1 for mono or 2 for stereo.

The last three return `unsigned int`. In the example they are called one after another:

```cpp
char* buffer = data->GetBuffer();
unsigned int length = data->GetBufferLen();
unsigned int sampleRate = data->GetSampleRate();
unsigned int channels = data->GetChannelNum();
```

What the buffer holds, according to the example, is uncompressed PCM audio: signed 16-bit samples stored little-endian at a rate of 32000 Hz, in mono or stereo.

Those properties map onto the flags of the FFmpeg command that the example gives for turning a mono capture into a WAV file:

```cmd
ffmpeg -f s16le -ar 32000 -ac 1 -i audio.pcm output.wav
```

Here `-f s16le` reflects the 16-bit signed little-endian encoding, `-ar 32000` matches the sample rate, and `-ac 1` matches a channel count of 1. Where `GetChannelNum()` reports 2, the file is stereo and the flag becomes `-ac 2`.